`go get`, an import and `anthropic.NewClient()` are the three steps that prepare a Go project for the Claude API. The command installs the Go SDK:

```bash
go get github.com/anthropics/anthropic-sdk-go/v2
```

The import uses the same path and brings in the `anthropic` package, and the constructor then creates the client that sends requests:

```go
import "github.com/anthropics/anthropic-sdk-go/v2"
```

```go
client := anthropic.NewClient()
```

With no arguments, the client resolves its credentials from the environment.